An outdoor cinema's chat helper runs its weather lookup when Claude requests it, then prints the raw string to moviegoers. The owner wants a natural reply from Claude.

The Claude Messages API produces one after a second request. The app appends Claude's reply as an assistant message, then a user message holding a `tool_result` block whose `tool_use_id` matches the call. In this Python SDK code, `response` is the first reply and `tool_use` is the block in it that requested the function:

```python
messages += [
    {"role": "assistant", "content": response.content},
    {
        "role": "user",
        "content": [
            {"type": "tool_result", "tool_use_id": tool_use.id, "content": weather}
        ],
    },
]
followup = client.messages.create(
    model="claude-opus-5-6",
    max_tokens=1024,
    tools=tools,
    messages=messages,
)
final_text = next(block for block in followup.content if block.type == "text")
print(final_text.text)
```

`weather` is the lookup's output, and `tools` is the same list sent the first time. Claude uses the result to answer the original question in a `text` block.